For a weekend astronomy-club bot, a hobbyist wants the shortest Python that holds a multi-turn chat with Claude and uploads only the latest question.

The Python SDK's thread helper for message threads, a Messages API beta, fits. `client.beta.messages.thread` accepts the same fields as a Messages request, and calling it sends nothing over the network. Requests go out with `thread.send`, one turn at a time:

```python
client = anthropic.Anthropic()

thread = client.beta.messages.thread(
    model="claude-opus-5-6",
    max_tokens=1024,
    cache_control={"type": "ephemeral"},
    system="You help amateur astronomers plan observing nights.",
)

thread.send({"role": "user", "content": "I have a small telescope."})
response = thread.send({"role": "user", "content": "What should I look at first?"})

for block in response.content:
    if block.type == "text":
        print(block.text)
```

The first `send` creates the thread and the second continues it, with the beta header added automatically. Reply text lives in the `text` blocks of `response.content`. The `cache_control` line is optional.